The Messages API tool loop with thinking, in which Claude thinks, calls a tool and receives the result in a second request, has stable status on these platforms: the Claude API, Amazon Bedrock, Amazon Bedrock (bedrock-runtime), Claude Platform on AWS, Claude Models on Google Cloud (Anthropic managed), Claude Models on Google Cloud (Google managed) and Microsoft Foundry. It is eligible for ZDR (zero data retention), and restrictions apply to Covered Models.